**Require approval for each command (Claude for Government)**

**Require approval for each command** is a setting under Integrations on the **Config** page of the Claude for Government admin portal. In Claude Desktop, it asks the member before Claude uses its shell tool. The setting applies to Claude Desktop and Claude Code. Its default is off, and in that state commands can run without asking.